**"Is it done yet?" arrives during a background job**

Claude has ended its turn, an async tool call on the Claude API is still running, and the user types a question. With no output available, the application forwards the question normally, and the call continues to run. With output available, the late result (a `tool_result` block for the earlier call) is placed first and the question last in the same message. Multiple result blocks need no particular order. Claude Haiku 5.5 is the exception, where the result and the user's text go in separate requests.